A beekeeping log app offers an "advanced run" panel, and its designer needs the exact list of agent settings that the panel can adjust for one job. With Claude Managed Agents (beta, header `managed-agents-2026-04-01`), one job corresponds to a session, an instance of an agent in an environment. Passing `agent` as an object with `type: "agent_with_overrides"` at session creation allows five fields to be changed: `model`, `system` (the system prompt), `tools`, `mcp_servers` and `skills`.

The panel should send only the fields that the beekeeper actually edited. Each field left out of the object is inherited from the agent version that the session references, so a run that changes only `system` keeps the agent's model, tools, MCP servers and skills. Omitting a field differs from sending `null`, which is a request to clear it.